**Q: When my custom tool blows up, I just log the traceback and move on. Fine for a Claude Managed Agents session with async tools (Python)?**

No, because the call keeps waiting until it has an answer. Anthropic's example client replies to every custom tool call it starts, on success or failure:

```python
try:
    text, is_error = run_custom_tool(call) or "(no output)", False
except Exception as error:
    text, is_error = f"{call.name} failed: {error}", True
send({
    "type": "user.custom_tool_result",
    "custom_tool_use_id": call.id,
    "content": [{"type": "text", "text": text}],
    "is_error": is_error,
})
```

Here `run_custom_tool` is your code and `send` wraps `events.send`. Normal output goes out with `is_error` False, and empty output is replaced by "(no output)". An exception turns into the tool's name plus the error, with `is_error` True. The agent reads that failure text, so word your exceptions with that reader in mind.